**Q: Finance here. What will look different on our bill after the Claude Enterprise seat change?**

The seat name on the line items. After Anthropic migrates your organization, billing line items show the new seat type, "Claude Enterprise", where they used to show Standard or Premium. Those two seat types are being retired and replaced by a single Claude Enterprise seat, with usage billed at API sticker price.

The conversion is done by Anthropic and needs no admin action to trigger it. Afterward, an admin should open Organization settings → Billing and confirm that the number of Claude Enterprise seats matches what your company expects.